**Does every Claude Enterprise org get Purview labels once an admin enables the beta?**

*A colleague told me it's an opt-in that works for everybody.*

Your colleague is wrong on both counts. Microsoft Purview sensitivity labels (classifications such as Confidential that are stored in a file) are in beta in the Compliance API for Claude Enterprise organizations, and no opt-in exists: there is nothing to turn on.

Coverage isn't universal either. Some organizations don't get labels, and examples include those on a HIPAA-ready Enterprise plan and those with zero data retention. When an organization doesn't get labels, Anthropic records no answer, so the `purview_sensitivity_labels` field is absent or `null`. The files themselves can still carry a label in that case.